A freelance web developer on a Pro plan opened her terminal in mid-August 2026 and wondered why her coding assistant had stopped asking permission before each command, when she had never touched its settings.

Anthropic had announced the change in an article dated August 7, 2026: auto mode would become the default in Claude Code, and new sessions on Pro, Max, and Team plans would run in it starting August 14. Auto mode replaces permission prompts with a classifier that checks each tool call.

What happened for a given person depended on earlier choices. Someone who had already set a different default might get a one-time prompt asking whether to switch to auto mode. For anyone with a pinned default, Anthropic said nothing changed.